**My cleanup script calls `GET /v1/models` on the Claude API and marks a model as gone once `retires_at` is earlier than today. One deprecated model has a date in the past, so it's retired, right?**

Not necessarily, and the script is checking the wrong field. When a model's `lifecycle` is `deprecated` and its `retires_at` date has already passed, the retirement is overdue. It has not happened yet.

The field that signals retirement in the List Models response is `lifecycle`, which takes the values `active`, `deprecated` or `retired`. Change the script to treat a model as retired only when `lifecycle` equals `retired`. Note that retired models are left out of the list unless you request `retired` explicitly with the `lifecycle[]` query parameter.